Hana, a research programmer, once pointed her terminal at a Google credentials file for an unrelated job. Today she signed in with her own Google account, Claude Code answered her prompt, and everything looks fine. She still can't be sure which credentials were used.

On Claude Models on Google Cloud (Anthropic managed), Claude Code normally relies on Application Default Credentials, the sign-in from `gcloud auth application-default login`. When the variable `GOOGLE_APPLICATION_CREDENTIALS` is set, though, Claude Code uses the file that variable names and ignores her sign-in. This holds even when a reply comes back, so a successful answer doesn't rule it out.

To fix it, she exits Claude Code, clears the variable in the same terminal, and starts Claude Code again:

```bash
unset GOOGLE_APPLICATION_CREDENTIALS
claude
```